`core.hooksPath` is `/dev/null` for git inside the `checkout` and `post-session` hooks of a Claude Code self-hosted runner (v2.1.280 or later; public beta on Team and Enterprise plans). Git therefore skips `.git/hooks` and any hooks directory that `~/.gitconfig` names. To supply your own, export a pair in the runner's environment:

```bash
export GIT_CONFIG_COUNT=1
export GIT_CONFIG_KEY_0=core.hooksPath
export GIT_CONFIG_VALUE_0='<hooks-dir>'
```

A value in the system git configuration is used only when the runner's user can't write that file, the directory it names or the hook files in it. An ignored value and the reason appear in a `[runner:warn]` line at startup.